When a user wants a video with a spoken script, such as a talking avatar, a promo, an explainer, a UGC (user-generated-content style) clip or a multi-scene ad, the QuickDesign skill in anthropics/claude-plugins-community has Claude use one model by default, for one segment or many. Just two conditions justify a different choice: an explicit opt-in from the user ("use Sora 2", "use Kling") or the model's removal from the registry. That default is Seedance 2.0 Reference-to-Video, slug `seedance-2.0-r2v`, served by fal or kie, marked primary in the `video_generate` category.